Given only a chat ID pasted by a colleague, a textile company's lookup tool has to show who owns the claude.ai chat, which model it used and a link to open it. The first version paged through the whole chat list to find that one row, then fetched the messages.

The list walk is unnecessary. The Compliance API's `GET /v1/compliance/apps/chats/{chat_id}/messages`, for Claude Enterprise organizations, returns the chat's own metadata next to `chat_messages`. Anthropic's example response shows `id`, `name`, `created_at`, `updated_at`, `deleted_at`, `href` (the claude.ai chat URL), `model`, `organization_uuid`, `project_id`, a `user` object with `id` and `email_address`, and a `tags` object. In Python:

```python
print(chat["name"], chat["user"]["email_address"], chat["model"], chat["href"])
```

For a chat that its user deleted in claude.ai, `deleted_at` is populated and the messages come back without their content.